**`image.tag` and image digests at a `cma-sandboxes` upgrade**

`image.tag` and the two image digests in the settings file of the `cma-sandboxes` Helm chart fix which images run Claude Managed Agents sandboxes on Kubernetes. A newer chart names the newer images by its own version, so pinned digests must be replaced with the newer release's or the old images keep running. Mirrored or self-built images are pushed under the newer release's version first, and `image.tag`, if set, changes to that tag. Images pushed under the tag already running restart nothing, yet `helm upgrade` reports success. On GKE a 0.1.0 dispatcher image stops instead, unless `gke.sandboxAPIVersion` is `v1alpha1`.